**Writing a stream handler for Claude tool calls with strict validation. What arrival patterns should I test for the tool's inputs?**

Test two. With strict tool use, which you enable by setting `strict: true` on a tool to guarantee schema validation of tool names and inputs, the Claude API can stream the inputs in either of these ways:

1. One parameter at a time as the call progresses.
2. All together at the end of the call.

A handler that supports only one pattern is incomplete. Add a test for long pauses as well, since `ping` events during a pause can be 30 seconds apart and idle timeouts need to be higher than that. Check the stop reason in the `message_delta` event before acting on the inputs.